Sample output such as `{"field_name": {"type": "text", "x": 100, "y": 200}}` shows Claude the JSON shape that a bundled script in an Agent Skill produces. Placed beside it are the exact command, the script's name `analyze_form.py`, and its one-line purpose, "Extract all form fields from PDF":

```bash
python scripts/analyze_form.py input.pdf > fields.json
```

Name, purpose, command and output format together make up a documentation pattern that Skill authors place under a heading titled "Utility scripts."